**Q: IT admin here. How do I run claude-for-msft-365-install, and what will it have me do?**

Use Claude Code, because claude-for-msft-365-install is a Claude Code plugin, not a Cowork plugin. It is part of the anthropics/financial-services repository. Install it, then run its setup command:

```bash
claude plugin install claude-for-msft-365-install@claude-for-financial-services
/claude-for-msft-365-install:setup
```

The plugin walks an IT admin through three jobs: generating the customized manifest for the Claude Microsoft 365 add-in, granting Azure admin consent, and writing per-user routing config via Microsoft Graph. The purpose of these steps is to provision the add-in against the firm's own cloud (Vertex AI, Bedrock or an internal LLM gateway) instead of Anthropic's API.